A family law clinic student has learned something that will disappoint her client and wonders whether she can put it into one of the clinic's standard form letters to get it out quickly. The `client-letter` skill in the legal-clinic plugin of Anthropic's anthropics/claude-for-legal repository says no. The skill produces template letters for routine matters only, such as appointment confirmations and document requests. It names three things that do not belong in a template letter: substantive advice, bad news and case strategy. Those go to the plugin's `/status client` command or to a conversation. For substantive advice in particular, the skill points to `/status client` or a conversation with the professor. So the student leaves the template aside and takes one of those two routes.